**Claude's turn is over, an async call is open, and the user just sent a follow-up. Queue it until the job finishes?**

There's no need. On the Claude API, if no late result is ready, send the user's message as usual, and the call stays running. If one is ready, place it ahead of the text in the same message. `tool_result` blocks always precede text, in any order among themselves:

```json
{
  "role": "user",
  "content": [
    { "type": "tool_result", "tool_use_id": "toolu_01", "content": "227 passed, 1 failed: test_login" },
    { "type": "text", "text": "Which test broke?" }
  ]
}
```

Claude Haiku 5.5 is the exception. For that model, send the ready result in a request of its own, and send the user's text after Claude's response.